Samir's team shares a server named `analytics` in the repository's `.mcp.json`, with a URL and an authorization header. To test against another address, he added a private entry with the same name containing only the new URL, assuming the header would carry over. His requests now go out without it.

This follows from how Claude Code resolves duplicates. When the same MCP server (a connection to an external tool) is defined in more than one place, Claude Code connects to it once, using the definition from the highest-precedence source. It takes that entire server entry, and fields are not merged across scopes.

Samir's private entry is at local scope, which ranks above the team's project scope, so it replaced the shared definition completely. The fix is to make his local entry complete, with the header as well as the URL.